Before upgrading a charting library, an engineer at a sports-statistics site needs to know which of Claude's packaged workflows rely on it and when each was last tested. Finding out means opening every folder.

An internal registry of Agent Skills, which are directories containing `SKILL.md` and any bundled files, answers both questions if two of its fields are filled in. **Dependencies** names whatever the Skill requires from outside: MCP servers, packages or external services. The charting library belongs there as a package, and a live-scores feed as an external service. **Evaluation status** holds the date of the Skill's most recent evaluation along with the results.

Filtering on Dependencies gives the engineer the affected Skills, and an old date under Evaluation status shows where to rerun evaluations, which should happen periodically to detect drift or regressions. Purpose, Owner and Version complete each registry entry.